`client.Messages.Batches.Cancel` in the Claude Go SDK has two return values: the batch object and an error. A Message Batch is a set of Messages API requests that Claude processes asynchronously. On the object that comes back from the cancel call, the `ProcessingStatus` field reads `"canceling"`.

```go
canceled, err := client.Messages.Batches.Cancel(ctx, batch.ID, anthropic.MessageBatchCancelParams{})
if err != nil {
    log.Fatal(err)
}
fmt.Println(canceled.ProcessingStatus) // "canceling"
```